**Why Claude apps gateway on AWS needs `terraform apply` twice**

Building and pushing the gateway image is left to the operator in the AWS Terraform example for Claude apps gateway (anthropics/claude-code), while the ECR repository that receives the image is created by Terraform. Deployment is split to fit the manual step in between. Following `terraform init`, the first pass is `terraform apply -target=aws_ecr_repository.repo`, whose warning about `-target` is normal. Once the image is in ECR, a plain `terraform apply` provisions the rest. The AWS example's README calls this the "two-pass apply".